Researching a company directly from Claude is the stated purpose of one plugin in the Claude marketplace on claude.com. The tagline on its page names three subjects of that research: "Deep research any account's teams, tech, and people". An account here is a company that the user wants to study, and the listing says any company can be researched. The plugin is called Sumble, and its page has an "Add to Claude" button.